The Workflow tool in Claude Code caps the number of agents working at the same time in each run. For inference-bound fan-outs, where a run spreads work across many agents, that per-run cap became adjustable upward on September 11, 2026, in Claude Code 2.1.269. A number from 1 through 256 goes into the environment variable added for this, `CLAUDE_CODE_WORKFLOW_MAX_CONCURRENT_AGENTS`.